# On-call runbook: Claude API errors in a PHP service

Use these steps for a service built on the Anthropic PHP SDK.

**Step 1: read the exception class.** The SDK throws a subclass of `Anthropic\Core\Exceptions\APIException` in two situations: it could not connect to the API, or the API answered with a 4xx or 5xx error.

**Step 2: for connection failures and timeouts, log the cause.** Call `getPrevious()` on `Anthropic\Core\Exceptions\APIConnectionException`. It can return `null`, so the handler must allow for a missing underlying exception:

```php
use Anthropic\Core\Exceptions\APIConnectionException;
use Anthropic\Core\Exceptions\APIException;
use Anthropic\Messages\Model;

try {
    $message = $client->messages->create(
        maxTokens: 1024,
        messages: [['role' => 'user', 'content' => 'Hello, Claude']],
        model: Model::CLAUDE_OPUS_5_6,
    );
} catch (APIConnectionException $e) {
    error_log($e->getPrevious()?->getMessage() ?? 'no underlying exception');
} catch (APIException $e) {
    error_log($e->getMessage());
}
```

**Step 3: explain surprising retry counts with response headers.** The status code does not always decide whether the SDK tries again. A response that includes `x-should-retry`, set to `true` or `false`, is handled according to that header instead.

**Step 4: explain pauses between attempts.** A `retry-after` header sets the length of the wait. Without one, the SDK falls back to a short exponential backoff, a delay that increases with each attempt.

**Step 5: check streams that die after going quiet.** Five minutes without data ends a started stream under default settings. If the service needs a different allowance, set `streamIdleTimeout` in seconds with `Anthropic\RequestOptions`, per request or for the whole client, for example `new Client(requestOptions: RequestOptions::with(streamIdleTimeout: 600))`.